**How to size a self-hosted Claude Managed Agents server for heavy dynamic workflow use**

Follow these steps when you operate your own Claude Managed Agents server and its agents use dynamic workflows (beta). In a dynamic workflow, an agent writes a script that starts many agents, and your server executes it in the background as a workflow run.

1. **Check whether the sizing applies.** It is meant for servers whose runs often get near 128 workflow agents working at once, the most that a server runs with `scheduler.max_concurrent_turns` left at its default.

2. **Start from the base allocation.** Plan 4 vCPUs and 8 GiB of memory for each server.

3. **Adjust for the Files API.** If you use it, add 1 GiB of memory. The CPU figure stays the same.

| Deployment | vCPUs per server | Memory per server |
|---|---|---|
| Without the Files API | 4 | 8 GiB |
| With the Files API | 4 | 9 GiB |

4. **Put the numbers where your platform takes them.**
   - On Kubernetes, open the server values file and find `server.resources`. Under it, set `requests.cpu` for the CPU and `limits.memory` for the memory.
   - On Docker Compose, size the host. The machine that runs the server needs the vCPUs and memory from the table.

Two details are easy to mix up on Kubernetes. The CPU value goes in as a request and the memory value goes in as a limit. Both belong in the server values file, which is a different place from the settings file that holds workflow settings such as `workflows.max_agents_per_run`.